Four hours of expected work suggests a cap of about twelve hours: a few times the estimate and still below a full day. That is how a limit is chosen for a dynamic workflow run, the multi-agent execution that a Claude Managed Agents (beta) agent writes and starts. The agent sets the shorter lifetime when its system prompt asks, with a line such as "Give the run a twelve-hour time limit." Without a shorter limit, the run keeps the default lifetime of 24 hours.